**Telling session events apart in Claude Managed Agents**

Events in a beta Claude Managed Agents session are labelled by a `type` string, such as `"user.message"`, `"user.interrupt"` or `"user.tool_confirmation"`. The full set of these strings is defined by `BetaManagedAgentsSessionEventType`. A single union covers every event type that a session has, and it is named `BetaManagedAgentsSessionEvent`.

```
BetaManagedAgentsSessionEvent =
  BetaManagedAgentsUserMessageEvent
  or BetaManagedAgentsUserInterruptEvent
  or BetaManagedAgentsUserToolConfirmationEvent
  or 39 more
```